**Comparison: pinned directories under three Linux configurations of Anthropic Sandbox Runtime**

On Linux, Anthropic Sandbox Runtime (srt) protects the directories above a protected path, meaning a write-denied path, a read-denied file or directory, or a masked credential file. It turns each existing ancestor into a mountpoint, which is called pinning. How far the pins reach depends on the write configuration.

**An ordinary write root.** Pins run from the protected path up to the allowed write root that covers it. Inside the sandbox, `mv` or `rmdir` of a pinned directory fails with `EBUSY` ("Device or resource busy"), and `rm -rf` of a nested repository leaves the pinned directories and protected files behind. Since a pin is buried under the mounts above it, reads, writes, creation, renames and hard links inside or across a pinned directory work as usual.

**`allowWrite: ["/"]`.** Pins reach every ancestor, other allowed write roots included. Given `allowWrite: ["/", "/work"]` and a protected path inside `/work`, `mv /work /work.bak` fails with `EBUSY`. The pins stop below the top-level directory, which is bound writable over them and becomes the one new filesystem boundary. Moving or linking between two top-level directories, such as `/tmp` and `/home`, meets `EXDEV` ("Invalid cross-device link"): `mv` falls back to a copy, whereas `ln` and a raw `rename(2)` have no such fallback.

**No write restrictions at all.** This arises with `filesystem.disabled` while credential masks remain in force, or when a library caller passes no write config while a `denyRead` entry or a mask still seeds a pin. The whole tree is bound writable, so the result matches the second case: the same pins, the same top-level covers and the same `EXDEV` boundary.